`Let Claude act on this reviewer's comments` is the question that Claude Code asks so that you can allow a reviewer in a private bitbucket.org or Azure DevOps repository. Until you allow that person, Claude can skip their comments during a watch, its ongoing work on your pull request. For someone you trust, add them as a reviewer, wait until they comment, type `/steward`, and answer yes. To change the answer later, edit `codeHostReviewers` in `~/.claude.json`.